`python -m computer_use` is the entry point of the computer-use-best-practices quickstart, a macOS reference implementation in Anthropic's claude-quickstarts repository. It takes the task as a quoted string:

```bash
python -m computer_use "open TextEdit and type hello world"
```

The command opens an interactive session. Before the agent loop begins, the program prints a safety banner and checks macOS permissions. Because the agent controls the real mouse, keyboard and screen with no safeguards, the quickstart's README strongly discourages running it outside a virtual machine and recommends a disposable macOS VM.